diligence-issue-extraction, a skill in Anthropic's corporate-legal plugin (claude-for-legal repository), addresses statutes cited by a user, a deal-team note or a sell-side disclosure for a proposition that seems wrong. When the text is unavailable from a connected research tool or the virtual data room (VDR), Claude is told not to invent a description. It marks the citation `[statute unretrieved — verify]` and then retrieves and quotes the text, asks the user to paste it, or flags it for outside counsel. The skill reasons that a confident wrong description of a real statute is worse than "I don't know".